A container for a garden-design app loads an environment file with the app's everyday Claude key, one scoped to a single project area. An admin job runs in the same image with an admin token added, yet the job behaves as though the token were not there.

The cause is precedence. The Python SDK client `anthropic.Anthropic()` can read Admin API credentials from the environment: an Admin API key in `ANTHROPIC_API_KEY`, or an access token with the `org:admin` scope in `ANTHROPIC_AUTH_TOKEN`. With both variables set, the SDK sends the API key, and the `ant` CLI does the same. Here that key is scoped to one workspace, which the Admin API workspace endpoints don't accept. The fix is to clear the key before the job starts:

```bash
unset ANTHROPIC_API_KEY
```

With only `ANTHROPIC_AUTH_TOKEN` set, the client sends the token.